**Older references to `Task`**

References to the subagent tool by its previous name, `Task`, are still accepted in the TypeScript Agent SDK, because that name was kept as an alias. The alias holds when the subagent tool is available to the session. `Task` and the current name identify the same tool, the one that returns a subagent's result as an `AgentOutput`. Its current name is `Agent`.